Merging two departments left a textile importer with duplicate Claude projects, and the removal call for one of them comes back refused with a note about chats.

The Claude Compliance API will not delete a classic project, meaning one whose `is_coordinated` is `false`, while chats are still attached. `DELETE /v1/compliance/apps/projects/{project_id}` answers with a 409 and type `invalid_request_error`:

```text
The "claude_proj_01KGp4eZNug9ri4kE35RSppq" project cannot be deleted as it has chats attached to it. Delete or detach all chats, and try deleting the project again.
```

Order matters: chats first, project last. List them with `GET /v1/compliance/apps/chats?user_ids[]={user_id}&project_ids[]={project_id}`, where at least one `user_ids[]` value is required. Remove each with `DELETE /v1/compliance/apps/chats/{claude_chat_id}`, then send the project delete again. Projects in the new projects experience have a different 409, about sessions that the API cannot delete.